Tool results in programmatic tool calling on the Claude API are deserialized by the code that Claude writes in the code execution container (tool version `code_execution_20260120` or later). When parsing fails, check that the tool returns string data that can be deserialized, then check that the tool description documents the output format clearly. A JSON array serialized as a string is one such return value:

```json
{
  "type": "tool_result",
  "tool_use_id": "toolu_01",
  "content": "[{\"customer_id\": \"C1\", \"revenue\": 45000}]"
}
```